**Q: I'm fairly new to Go and to the Anthropic SDK. I have a federation rule's ID, and I'd like to check which workspaces it has and attach one more. What am I looking for?**

Look one level below the rules service, at `client.Organization.Federation.Rules.Workspaces` in the Anthropic Go SDK. Two of its methods cover this, and both take the federation rule ID as their string argument.

`List` sends GET /v1/organizations/federation_rules/{federation_rule_id}/workspaces and returns `*pagination.PageCursor[anthropic.FederationRuleWorkspace]`. `Add` sends POST to that identical path and returns a single `*anthropic.FederationRuleWorkspace`. Each method has its own params type, shown here:

```go
// client is your SDK client; ctx is a context.Context.
var query anthropic.OrganizationFederationRuleWorkspaceListParams
page, err := client.Organization.Federation.Rules.Workspaces.List(ctx, federationRuleID, query)

var body anthropic.OrganizationFederationRuleWorkspaceAddParams // fill in before calling
added, err := client.Organization.Federation.Rules.Workspaces.Add(ctx, federationRuleID, body)
```